**Half-cleaned CI runner: `ant` stops before sending anything**

*This runner once used Anthropic's federation. I removed `ANTHROPIC_IDENTITY_TOKEN_FILE`, left the rest, and switched the job to Claude Models on Google Cloud (Anthropic managed). Now `ant` errors out.*

A partial set explains it: the `ant` CLI stops with an error if only some of Anthropic's federation variables are set. Restoring the missing one is the wrong fix, because the CLI can then use those variables instead of your Google Cloud settings. Unset all five before running it:

```bash
unset ANTHROPIC_FEDERATION_RULE_ID ANTHROPIC_ORGANIZATION_ID \
  ANTHROPIC_SERVICE_ACCOUNT_ID ANTHROPIC_IDENTITY_TOKEN \
  ANTHROPIC_IDENTITY_TOKEN_FILE
```

For this offering, `ant` gets its token from Google's Application Default Credentials.